Gabriel's nightly security scan fails and he cannot tell why. He is thinking of dumping every log he can find.

Troubleshooting the Claude Security GitHub Action has an order. First come the run's error annotations, the job summary and the failed step's log. If those give no reason, Gabriel can upload the session's record as an artifact. The record is the file `${{ runner.temp }}/claude-execution-output.json`, and the upload belongs in a last step under `if: always()`.

Strict conditions apply. That upload, or turning on step debug logging, should be done only in a private test repository. The record can hold a credential from the scanned code, so it should not be printed, and it should be deleted after use. Gabriel reproduces the failure in a private test repository and removes the record once he has read it.